A freelance developer named Tomás is adding a button to a yoga studio's Android app so that members can drop into live classes. He has the pieces but is unsure what should happen first, and which part belongs on the server.

The Android Join/Start Pattern, an example in the Meeting SDK skill of the partner-built Zoom plugin in Anthropic's knowledge-work-plugins repository, sets the order for joining a Zoom meeting as an attendee:

1. The backend creates a short-lived SDK signature/JWT (JSON Web Token).
2. The app initializes the SDK and verifies that the init callback reported success.
3. The app executes the join with a normalized meeting number plus the passcode.

For Tomás, the server's work comes first, and the join comes only after initialization has been confirmed. In this pattern, a normalized meeting number is a string of digits. The app also subscribes to meeting status callbacks before the join call returns.